**Our long-running Claude agent compacts several times. If the most recent compaction ran on a model with preserved thinking, the thinking in the turns we kept is safe, right?**

The latest compaction alone isn't enough. With Claude API compaction (beta, `compact-2026-09-04`), a thinking block in a kept turn, meaning a turn that follows the compaction block, stays valid only if every compaction request since that thinking block was produced ran on a model with preserved thinking. A turn carried through two compactions needs both to qualify, so a first compaction on a model without preserved thinking isn't repaired by the second.

One way to satisfy the rule is to send each compaction request to the same model the conversation uses. If your agent runs on claude-opus-5-6, which has preserved thinking, compact on claude-opus-5-6 every time.